Crossword clues for a daily puzzle app come from Claude Opus 5 over the Claude API. The developer wanted the model to answer without reasoning first, so she deleted every related field from the request, yet the model still reasons.

Thinking, the model's reasoning before its reply, is on by default on Claude Opus 5. A request with no `thinking` parameter therefore runs with adaptive thinking; omission does not disable it. Turning it off takes an explicit setting in the request body, together with a compatible effort level:

```json
{
  "thinking": {"type": "disabled"},
  "output_config": {"effort": "high"}
}
```

Claude Opus 5 accepts `disabled` at effort `high` or below. Combining it with `xhigh` or `max` returns a 400.